**Q: I've decorated my Python function with `@beta_tool`. How do I get Claude to use it, and how do I see the messages?**

Call `client.beta.messages.tool_runner()` in the Anthropic Python SDK. It creates the tool runner, a beta helper that executes tools when Claude calls them. Pass decorated functions directly in `tools`, then iterate over the runner to get each message.

```python
from anthropic import Anthropic, beta_tool

client = Anthropic()

@beta_tool
def calculate_sum(a: int, b: int) -> str:
    """Add two numbers together.

    Args:
        a: First number
        b: Second number
    """
    return str(a + b)

runner = client.beta.messages.tool_runner(
    model="claude-opus-5-6",
    max_tokens=1024,
    tools=[calculate_sum],
    messages=[{"role": "user", "content": "What's 15 + 27?"}],
)
for message in runner:
    print(message)
```

More tools go in the same list.